**How much of your audience will see connector sign-up? A planning worksheet**

Before forecasting sign-ups from the **Continue with Claude** dialog box, which Claude shows to people adding a listed connector under the Signing in with Claude beta, answer three questions.

**1. Does the connector qualify?** A form displayed in Claude before connecting removes the dialog box. Region pickers, server URL fields, and other required fields all count. The same form can hide the connector or its test button in the Claude Console. To appear there with a test button, the listing also has to be published and **Verified**, have at most one server address, and set **Authentication requirement** to **Always required**. Look with a Claude account that is both a Console Admin and a manager of the listing, or the connector may be missing.

**2. Which organizations do your users belong to?** Subtract people in Claude Enterprise organizations; only the connector's test page can show them the dialog box. Subtract members whose admin manages how they sign in to your connector. On Team, the person who adds the connector for the whole organization sees nothing, while members see the dialog box on their first connection.

**3. Where do they connect?** Subtract connections made in Claude for iOS or Claude for Android. Treat plugins as uncertain: adding a plugin (a bundle of connectors and tools) that includes your connector with others shows no dialog box, yet one can appear later in the plugin's setup.

When comparing the forecast with real results, skip the first 2 hours after Anthropic turns the dialog box on.